**Q: Lowest-memory way to stream in the Anthropic TypeScript SDK? I only forward chunks and never need the finished message.**

Use `anthropic.messages.create({ stream: true, … })`. It returns an async iterable of the chunks in the stream and uses less memory than `anthropic.messages.stream()`, most notably because it does not accumulate a message object for you.

```ts
import Anthropic from '@anthropic-ai/sdk';

const anthropic = new Anthropic();

const stream = await anthropic.messages.create({
  model: 'claude-sonnet-5-6',
  max_tokens: 1024,
  messages: [{ role: 'user', content: 'What are the first 3 prime numbers?' }],
  stream: true,
});

for await (const chunk of stream) {
  console.log(chunk);
}
```

The trade-off is that assembling a complete message becomes your job. If you later need an accumulated message or event listeners, switch to `anthropic.messages.stream()`, which returns a `MessageStream` with those helpers.